# Editing exercise: fix five sentences in an internal wiki entry on EFS

Each draft sentence below describes Enterprise Frontier Safeguards (EFS), Anthropic's beta Zero Data Retention (ZDR) offering for eligible organizations that use Claude's most capable models. Find the error before reading the correction.

**Draft 1:** "Our Business Associate Agreement extends to EFS workspaces."
**Correction:** The Business Associate Agreement (BAA) does not cover EFS, and EFS is not a HIPAA-eligible service. Do not send protected health information (PHI) to a workspace that uses it.

**Draft 2:** "Claude Managed Agents sessions run in any EFS workspace and inherit ZDR."
**Correction:** Both halves are wrong. Sessions can run in some EFS workspaces only. They are ineligible for ZDR, since Anthropic stores each session's data, including prompts and responses, and EFS leaves that data uncovered.

**Draft 3:** "On Amazon Bedrock, ask the Anthropic account team for EFS."
**Correction:** On Amazon Bedrock, access comes through AWS. The Anthropic account team is the route for Claude Models on Google Cloud (Google managed).

**Draft 4:** "The Cyber Verification Program works with EFS everywhere and with Legacy ZDR automatically."
**Correction:** EFS supports the program on some platforms. Using it with Legacy ZDR takes a data retention exemption that covers the program.

**Draft 5:** "Anthropic trains on enterprise data unless we opt out."
**Correction:** The default is the reverse. Without explicit permission, Anthropic does not use enterprise data to train Claude models.